Fallback has to be handled on the client side for Messages API traffic that goes through Amazon Bedrock's `bedrock-mantle` endpoint. Code written for a platform with server-side fallback needs to switch to the client-side fallback pattern when it moves to Claude in Amazon Bedrock. The piece that `bedrock-mantle` lacks is the `fallbacks` parameter.